`allowedProviders`, a managed setting in Claude Code v2.1.285 or later, is an array of strings naming the services a machine may reach Claude through. It accepts nine values:

- `"anthropic"`: the Anthropic API on Anthropic's own host
- `"bedrock"`: Amazon Bedrock
- `"vertex"`: Google Cloud's Agent Platform, formerly Vertex AI
- `"foundry"`: Microsoft Foundry
- `"anthropicAws"`: Claude Platform on AWS
- `"anthropicGoogleCloud"`: Claude Models on Google Cloud (Anthropic managed)
- `"mantle"`: the Amazon Bedrock Mantle endpoint
- `"customEndpoint"`: an API sent to another host
- `"gateway"`: a Cloud gateway sign-in

A cloud provider's entry means that provider's own service, including its regional, FIPS, and private endpoints.